When an app calls Claude on behalf of its users, each request should be attributed to the person it serves. The work begins server-side: for every user, the backend makes one profile through `/v1/user_profiles`, the API's user profiles endpoints, and saves the profile's ID alongside that user. It then hands the ID to the app. In the beta Claude for Foundation Models Swift package, which targets the OS 27 betas, the app supplies that ID (here `profileID`) at model creation through `userProfileID:`:

```swift
let model = ClaudeLanguageModel(
  name: .opus5_5,
  auth: .appAttest(clientID: "clid_..."),
  userProfileID: profileID
)
```